**`stop_reason` as a three-way switch**

`stop_reason` selects the next request of an async tool loop when a Claude Messages API response contains a server tool or MCP connector call with no result yet.

- `pause_turn`: send the response back, and put no `user` message after it.
- `tool_use`: answer the response's `tool_use` blocks in one `user` message, and don't hold a wait call.
- Any other value, `max_tokens` for example: leave the response out of `messages`.